`video-clips` and `video-editor` are two skills in the VideoDB plugin for Claude. The first cuts clips from a video. A clip can be a time range, as in "cut 1:10 to 1:40", or a highlight reel or supercut of the moments that match what the user names. The second does video editing on a timeline, either editing a video or putting one together from the user's clips, photos and audio.